Monday's sprint board at a pet-grooming booking service has a ticket to connect the team's AWS account to the company's Anthropic organization, estimated at one hour. The work itself happens in Anthropic's Verification Portal, where a cloud account becomes a linked cloud account. The ticket should open with a check, because four conditions call for contacting your Anthropic account team before you link:

1. The account already has zero data retention (ZDR) or a data retention exemption.
2. You offer ZDR to your end customers.
3. Another of your Anthropic organizations uses the account.
4. It is an AWS GovCloud (US) account, or the standard account associated with one.

The developer asks the AWS admin about the account's history and type. If any condition is true, the ticket waits on the account team. Checking first matters because you can't unlink the account yourself afterward.